**Q: I'm GC at a listed company. Since Public Company is one of the four modules in Anthropic's Corporate Counsel Plugin, it already comes with its own skills, right?**

Not yet, according to the plugin's README. Public company governance is one of the four practice areas of the Corporate Counsel Plugin (`corporate-legal`, in the claude-for-legal repository), but the skills table lists no skills for that module. The note under the table reads: "Public Company skills coming in next release." The README's role mapping gives a general counsel at a public company M&A + Public Company + Board & Secretary, and the M&A and Board & Secretary modules do have listed skills, such as closing-checklist and board-minutes.